The launch of a banking dashboard has slipped, and the project manager's draft for leadership opens with four paragraphs of wins before mentioning the delay near the bottom. He wonders whether the order matters.

According to the stakeholder-update skill in Anthropic's product-management plugin, this is the most common mistake in stakeholder updates: burying the lead, meaning that the most important thing does not come first. The skill's remedy is to start with the most important thing. On bad news it says, "If there is bad news, lead with it. Do not hide it after good news." His update should therefore open with the slipped launch. The skill's guidance on communicating risk also warns against vagueness, so he should specify what is delayed, for how long and why.